**Can I pass my OAuth token to an MCP server as a URL parameter? It would make testing with curl easier.**

No. The Model Context Protocol (MCP) authorization specification, version 2026-07-28, says access tokens MUST NOT appear in the URI query string. On HTTP-based transports, an MCP client puts the token in the `Authorization` request header, as OAuth 2.1 Section 5.1.1 defines it:

```
Authorization: Bearer <access-token>
```

Sending it once at the start isn't enough. The header is required on each HTTP request that the client makes to the server. More broadly, token handling has to conform to OAuth 2.1 Section 5, "Resource Requests". Authorization is optional in MCP, and these rules apply to HTTP implementations that support it.